**Q: I overrode a setting for my organization in Claude for Government and now want to go back to inheriting it. If I hit reset, will I wipe out what the tenant configured?**

No, a reset removes only your own level's value. On the Config page, expand the setting, select **Reset to default**, and save. The setting then returns to whatever the level above provides. Config values resolve through a chain of levels: the Anthropic default, the tenant, tenant-wide group settings, the organization, and organization group settings. Values set at the other levels are untouched and remain in effect once yours is gone, so despite the button's name, you inherit the tenant's value if the tenant has set one.